A doctoral student in a lab spends more time wrestling with data files than running experiments. She wonders whether a scientist who picks up programming out of necessity can build a long software career.

Niklas Gustavsson, Chief Architect and VP of Engineering at Spotify, described that path in his Office Hours interview with Boris Cherny. He is a molecular biologist by training. During his PhD studies he faced a lot of data from genome sequencing, then considered big data, and felt he needed to improve his programming. What he intended as a sabbatical year became, by his count, close to 30 years in the industry. He worked primarily on backend distributed systems for several companies near where he lives, joined Spotify in 2011, and said he had been there since.